During a print job, a 3D-printing assistant receives fresh nozzle and bed temperature readings with each user message. The developer inserted those readings just above the troubleshooting manual, and now the manual gets processed from scratch on every turn.

In Claude API prompt caching, content that changes on every turn belongs at the end of the prompt, after the last breakpoint. A breakpoint is a block carrying `cache_control`, and the cache key covers the exact bytes up to it. Readings placed before the marker alter that key each turn, while readings placed after it leave the prefix intact.

```json
"system": [
  {"type": "text", "text": "<troubleshooting manual>", "cache_control": {"type": "ephemeral"}}
],
"messages": [{"role": "user", "content": [
  {"type": "text", "text": "<current readings and question>"}
]}]
```

Since `messages` render after `system`, this layout puts the per-turn readings behind the stable manual.